In-house counsel at a board game publisher sends the engineering team two questions about the Anthropic safeguards program they plan to use for an internal playtest-notes summarizer on Claude Platform. How mature is it, and which contract governs it?

The developer can answer both. Enterprise Frontier Safeguards (EFS) is in beta. It is available under the company's agreement with Anthropic, and examples of such agreements include the Internal use only terms, the Commercial Terms of Service, and the Service Specific Terms. Counsel can read the Commercial Terms of Service at https://www.anthropic.com/legal/commercial-terms and the Service Specific Terms at https://www.anthropic.com/legal/service-specific-terms. The developer should also mention that only companies Anthropic approves can turn EFS on.